**Timeline: Claude Code 2.1.316, 2.1.317 and the Opus 4.8 fast mode dates**

**Release 2.1.316**

- Team and Enterprise logins stopped seeing an approval prompt for server-managed settings fetched from Anthropic's API. A stored copy of those settings that fails to verify is refused.
- The Claude apps gateway gained `managed.policy_mode: layered`. Under it, all policies matching a developer apply, each one merged over those listed below it, where otherwise only the first applies.
- Cloud sessions gained a form card. A user can complete or decline a form requested by an MCP server (an external server connected to Claude Code). Such requests had been canceled unseen.

**Release 2.1.317**

- A link card joined the form card in cloud sessions, so a link that an MCP server asks the user to visit can be opened or declined and no longer goes unseen.
- The Read tool lost its "file unchanged since your last Read" stub. A repeat read of an unchanged file returns the content.
- Self-hosted runners improved their recovery. Following a 5xx other than 501 or 529, a runner's next poll and a runner session open new connections and leave the failed one unused. An unanswered heartbeat also makes a session open new connections instead of trying idle ones one by one.

**Calendar dates given in the 2.1.316 changelog**

- *October 30, 2026:* Fast mode for Opus 4.8 is deprecated as of this date.
- *November 30, 2026:* It will be removed. From then on, fast mode requests on Opus 4.8 return an error and do not fall back to standard Opus 4.8. The changelog directs users to Opus 5.5 to keep the speedup.